**Setup stopped at the two-certificate limit during an MCP tunnel CA replacement**

*Mid-replacement on a Claude Enterprise MCP tunnel, setup halted because of the certificate limit. Start over from step one?*

Don't restart the procedure. The tunnel allows two certificate authorities (CAs), so free a slot first. If two clusters or first hosts each use one of the listed certificates, remove one install. Otherwise, revoke a certificate that's unused.

Once there's room, pick the procedure up at the **Run setup** step. For the later steps that refer to the old CA, use the old fingerprint from your records, the one you noted when the replacement began.